**Q: TypeScript is complaining twice in my Zoom Video SDK UI Toolkit project: once about the CSS import and once about the config object. Can I just put `@ts-ignore` on both?**

For the CSS import, the Zoom plugin's `ui-toolkit/web` skill (anthropics/knowledge-work-plugins) says to avoid `@ts-ignore` except in throwaway demos. Configure TS/CSS handling instead, preferably with a global `*.css` module declaration:

```typescript
declare module "*.css";
```

The config type error has a different fix, which is to type the config as `any`. The skill's React example does this for the object it passes to `joinSession`:

```typescript
const config: any = {
  videoSDKJWT: jwt,
  sessionName: sessionName,
  userName: userName,
  sessionPasscode: '',
  features: ['video', 'audio', 'share', 'chat', 'users', 'settings'],
};
```